Priya leads a six-person backend team whose pull requests pile up faster than anyone can read them. She also wants someone to turn small requests left in PR comments into actual commits. These are two separate jobs, and Claude has a separate tool for each on GitHub.

For reading pull requests, the fit is Code Review, a managed service on Team and Enterprise plans that is turned on rather than built. It posts findings as inline comments. For turning comments into commits, the fit is the Claude Code GitHub Action, `anthropics/claude-code-action@v1`, which Priya wires up herself in a workflow file.

The recommended order is to start with Code Review. Priya moves to the action once she needs Claude to do something in CI, such as implementing a change, rather than just comment on it.